Grant sells commercial kitchen equipment and spends the end of every day looking up customer records and updating deals. He asks his sales operations lead whether the company's AI agent can be linked to the customer database.

For @claude (Claude Tag), the GitHub repository anthropics/claude-tag-plugins has two plugins for CRM, or customer relationship management, systems. The hubspot plugin covers contacts, companies, deals and tickets, along with CRM search and associations. The salesforce plugin covers querying records, CRUD operations on objects (create, read, update, delete), describing the schema and composite requests.

Since each service in the repository is its own plugin, the operations lead installs whichever matches Grant's company: hubspot if the records are in HubSpot, salesforce if they are in Salesforce. After installation, the plugin's skills activate automatically when relevant.